A data engineer's streamed Claude responses include JSON that arrives in fragments, and she wants a debug view in her Ruby tool that shows the JSON growing. She has been gluing the fragments together in a buffer of her own.

The Anthropic Ruby SDK yields `Anthropic::Streaming::InputJsonEvent` whenever the API returns a JSON `content_block_delta` event on a `MessageStream`, the object from `client.messages.stream`. The event includes both the delta and the accumulated snapshot. `event.partial_json` is the newest piece, for example `' there"'`. `event.snapshot` is the JSON accumulated so far, for example `'{"message": "Hello, there"'`.

```ruby
stream.each do |event|
  case event
  when Anthropic::Streaming::InputJsonEvent
    puts("new: #{event.partial_json}")
    puts("so far: #{event.snapshot}")
  end
end
```

The example snapshot has no closing brace yet, because a snapshot shows only what has arrived up to that event.